`search_result_index: 0` and `search_result_index: 1` appear side by side when a Claude Messages API answer cites two developer-supplied `search_result` blocks. Take a request to `claude-opus-5-6` whose opening user message includes a pre-fetched result titled "Product Overview" and whose later `tool_result` returns one titled "Pricing Plans". Citations to the overview carry index 0 and citations to the pricing page carry index 1, because that is the order of the two blocks in the conversation. Both blocks have citations enabled.